**When should the tests get written in a Claude project that runs over several context windows, and where should their status live?**

Before the work itself begins. Ask Claude to create the tests first and to track them in a structured format, such as a file called `tests.json`. Doing it in that order gives Claude a better ability to iterate over the long term, which matters when the task outlasts a single context window.

Add a reminder that the tests are important, and state the reason along with the rule. This wording works as a model:

```text
It is unacceptable to remove or edit tests because this could lead to missing or buggy functionality.
```

The reminder forbids two things: deleting a test and editing one.